**Q: My teammate submitted our Linked billing app, then went on leave. How will I learn what Anthropic decided?**

Open the app's page in the Claude Console, which displays the result when the review ends. Don't count on your inbox: Anthropic usually emails the person who published the app, or, for a change to a live app, the person who saved the change. If the app was approved, it's live, the OAuth apps page lists it as **Active**, and **Who can link** reads **Any Claude user**. If the status is **Not approved**, you can't publish the app again yourself. Linked billing apps are part of Claude Platform OAuth, currently a beta service.